**A Rust or Ruby codebase has two routes to self-hosted tool execution**

When your services are written in Rust, Ruby, Java, PHP or C# and you want Claude Managed Agents (beta) tools to execute in your own container, something must still poll Anthropic's work queue. One route is the command line:

```
ant beta:worker poll
```

The other is a worker process in Python, TypeScript or Go, the only SDKs that ship `EnvironmentWorker` and the poller for `self_hosted` environments. On Claude Models on Google Cloud (Anthropic managed), both routes are closed and the worker has to be custom-written.